**Activate request for External Storage**

`client.beta.organization.external_storage.activate` is the Python SDK method that sends the Admin API's activate request, which has no body. External Storage is Anthropic's record of your Amazon S3 bucket for Enterprise Frontier Safeguards customer-owned storage (beta). While the request runs, Anthropic checks the bucket, its KMS key, and the roles for Sealed Safety Data. When all checks pass, `storage.status.type` is `available` and the bucket is ready to attach to a workspace.

```python
import anthropic

client = anthropic.Anthropic()

storage = client.beta.organization.external_storage.activate(
    "estrg_01SDCCSbTxrXDpWc1phhtcfK"
)

print(f"status: {storage.status.type}")
```